Status 400 is shared by all three async tools errors that can occur when you create a Claude Managed Agents session (beta, header `managed-agents-2026-04-01`). One occurs when a model doesn't support async tools, one when async tools aren't available for the session, and one when the request sets `async_tools` to `null`. The error code `async_tools_unsupported` comes with the unsupported-model error and the availability error.